**My sandbox chart `helm upgrade` failed on a `.spec.replicas` conflict during the self-hosted Claude Managed Agents move to Agent Sandbox `v1beta1`. Can I skip ahead?**

No. Step 3, which switches each environment, must have a successful upgrade before you continue. When the `.spec.replicas` conflict is the only failure, repeat the whole step with `--force-conflicts` on the Helm command:

```bash
kubectl -n cma delete sandboxwarmpools --all
helm upgrade cma kubernetes/chart --namespace cma -f cma-values.yaml --wait --force-conflicts
kubectl -n cma rollout restart deployment
```

Use that environment's namespace, Helm release, values files, and `--set` options, from the top directory of the server's release archive. Read the error fully first, since this remedy applies to that conflict alone.